`init` is the component of the Verity by Codacy plugin that sets Verity up in a project. It asks the setup questions in the session, signs in and runs the install. The questions cover sign-in and what Verity calls the Standard. For the Standard, the user chooses between using the team's Standard and writing project rules from a repo profile.